A purchasing assistant trying out a sample inventory agent asks about a tent whose stock sits exactly at its restock threshold. He wants to know whether the agent is supposed to order more in that borderline case.

Under the reorder-policy skill of StockPilot, the example agent in Anthropic's Code with Claude 2026 workshop, it is not. The first decision rule tells Claude to reorder only if `on_hand < reorder_point`, where `on_hand` is the stock currently held and `reorder_point` is the product's threshold from `/mnt/user/data/products.csv`. If `on_hand ≥ reorder_point`, the answer is "no reorder needed" and the skill says to stop there, without working out a quantity. Stock equal to the threshold falls in that second case. The skill's own worked example shows the other outcome: SKU-0057 has `on_hand = 38` and `reorder_point = 120`, and since 38 < 120, it is reordered.